The Token + Scope Playbook in the partner-built Zoom plugin, found in Anthropic's knowledge-work-plugins repository, names the wrong OAuth app type as the number one cause of the complaint "token works for endpoint A but not endpoint B". The two app types it considers are Server-to-Server OAuth, used for backend automation, and User OAuth, used for per-user actions. Identifying which of them is in use is the playbook's first diagnostic step for Zoom REST API token failures.